While testing the service that fronts his company's billing tools, Kwame sends it a credential addressed to a different destination, and the request goes through.

His library probably isn't running two of the checks that Claude Tag's identity token needs. This token is the signed JWT that Claude presents through Federated agent access, and most JWT libraries check issuer and audience only when configured to.

The issuer check requires `iss` to be exactly `https://identity.anthropic.com/agents`, including the `/agents` path. The audience check requires `aud` to be the value registered for the gateway, cloud provider or authorization server. For Kwame's gateway that is the HTTPS address he registered, such as `https://gateway.example.com`. Because `aud` is a one-element JSON array, he should use the library's audience option rather than compare raw text. The audience identifies the destination, not his organization, so he must check the subject too.